Status, scorecard, engaged people, and recent activity each show up in the name of an opportunity tool on one Claude marketplace listing: `get_opportunity_status`, `get_opportunity_scorecard`, `get_opportunity_engaged_people`, and `get_recent_opportunity_activity`. A fifth, `ask_sales_ai_about_opportunity`, completes the group named for opportunities. These five tools belong to Backstory, the plugin that links Claude to a team's deal and account history.